`startup_failure_reason` is a field in Claude Code's `result` message under `--output-format stream-json`. For refused resumes into a git worktree (a session's isolated checkout), it takes these values:

* `worktree_unverified` for the `could not verify worktree` error
* `worktree_resume_refused` for the `cannot resume into worktree` and `The worktree binding is kept` errors

An application can branch on the field instead of matching error text. Before Claude Code v2.1.274, the result carried no `startup_failure_reason` field.